**What's a reliable way to pull the answer out of a Claude response in Python?**

*I've been grabbing whatever comes first in the content list. A reviewer flagged it without explaining.*

The reviewer's concern is block order. A Messages API response returns `content` as an array of typed blocks, and the `text` block that holds the answer can follow a `thinking` block. Position zero therefore isn't always the answer. This matters on models such as Claude Opus 5.6, where thinking is always on. Select the block by its type with the Python SDK:

```python
import anthropic

message = anthropic.Anthropic().messages.create(
    model="claude-opus-5-6",
    max_tokens=1024,
    messages=[{"role": "user", "content": "Can you describe LLMs to me?"}],
)
print(next(block.text for block in message.content if block.type == "text"))
```

The expression returns the first `text` block whether or not a `thinking` block precedes it.